Marta builds firmware, and her project folder holds a shortcut that points to a library stored elsewhere on her disk. After an update, her terminal coding assistant turns down a path that goes through the shortcut, and it asks before touching another path that she thought of as part of the project. She wonders whether she broke something.

Claude Code 2.1.327 is a likely explanation. That release of Anthropic's agentic coding tool tightened path checks in two ways. First, the checks began refusing some symbolic links, which is the proper name for her shortcut. Second, the release changed what counts as inside a working directory, so some paths now ask for permission. Both changes are partial: some links are refused and some paths ask, not all of them. A refusal or a new prompt of this kind can appear in 2.1.327 without any change to Marta's own configuration.